The general counsel of a toy company finds knockoffs on a marketplace and wants a letter out the door by lunch. He asks a colleague what will happen between typing the command and holding a finished file.

In send mode, the cease-desist skill of the ip-legal plugin (Anthropic's anthropics/claude-for-legal repository) has Claude walk through a fixed sequence. It identifies the right being asserted, the conduct, the relationship and the demand. It then calibrates to the company's enforcement posture from the practice profile, drafts the cease-and-desist letter, and runs a pre-delivery gate.

```
/ip-legal:cease-desist --send
```

The skill calls that last checkpoint the "loud gate". It runs before any final draft is written to disk, and the instruction to Claude is direct: "Do not skip it." The skill describes sending such a letter as a first step toward litigation.